**Why a `true` in committed settings doesn't fetch a plugin**

A repository can set a plugin to `true` in its `.claude/settings.json` and Claude Code still won't fetch it if the plugin has an external source. The same holds when the `true` sits in a `.claude/settings.local.json` that is tracked by git. For the fetch to happen, the enabling value must come from managed settings, from the `--settings` flag, from an untracked `.claude/settings.local.json`, or from your own user settings. Those are the only sources that make Claude Code fetch an external-source plugin.